Why would a Claude Fable 5.2 conversation that worked one turn ago now return a 400 error, no matter how often the same request is resent? One cause is an edit upstream of a returned `thinking` block, such as a changed entry in `tools`, a revised `system` prompt, or an altered earlier message. Claude Fable 5.2 accepts a thinking block only alongside the content that originally preceded it. The validation that enforces this rule is called the prefix check.